**My error handler never fires on Claude streaming refusals**

I assumed that a blocked response would come through as an error event, so I put my cleanup there. It never runs, and the partial text stays on screen. Is this a bug?

**Answer:** No, the assumption is the problem. When a safety classifier stops a streaming response in the Claude API, the stream closes in the normal way and sends no error event. The signal is the stop reason, `"refusal"` in the Messages API, and it comes only at the end of the stream. Events that you already received stay as they were, which means the API can't take back text that's on screen. Move your cleanup to the point where the stream finishes, read the stop reason there, and clear the text yourself.